# Case study: moving a Helm-based MCP tunnel off a cluster that is being retired

A platform team runs a Claude Enterprise MCP tunnel in a cluster called `east`, which is due to be shut down. A new cluster, `west`, is ready. The team moves the tunnel by adding an install (a separate copy of the tunnel stack) in `west` and removing the `east` install afterward.

**The arithmetic of the overlap.** All installs of a tunnel may total at most three tunnel clients, one for each pod or host. The Helm chart value `gateway.replicaCount` is 2 by default, so two default installs don't fit.

| Option | `east` | `west` | Total | Allowed |
|---|---|---|---|---|
| Both defaults | 2 | 2 | 4 | No |
| Small new install | 2 | 1 | 3 | Yes |
| Reduce the old install | 1 | 2 | 3 | Yes |

The team picks the third row. Because the count in `east` changes, they must apply that change in `east`.

**The order of work.**

1. Meet the Helm prerequisites for `west`, including its IP allowlist entry and outbound connections.
2. Settle the replica counts and apply the new one in `east`.
3. From a new directory, follow the Helm setup from start to end with a count of 2. The setup marks the steps that differ for another install of an existing tunnel.

**Behavior while both run.** Any connected tunnel client can receive a request, so traffic can arrive at either cluster during the overlap. The team gives `west` the same routes as `east`. They also confirm that each MCP server accepts a request for a session that began through the other install.